**Hearing which permission mode is active in Claude Code**

A line like `[accept edits on]` or `[plan mode on]` tells a screen reader user which permission mode Claude Code has just switched to. It appears once, and later redraws don't bring it back. You get it in screen reader mode when you cycle permission modes with `Shift+Tab`. Switching by command is a known limitation of the mode: typing `/plan` enters plan mode without Claude Code announcing the change.